**Date arithmetic as a tool for Claude**

A result such as "Monday, June 27, 2050 12:00:00 AM" is the kind of formatted datetime string that Claude gets back when it delegates date addition in the reminder example from Claude Academy's Vertex AI course. Six time units are supported: months, weeks, days, hours, minutes and seconds. The Python tool function that performs this calculation and formats the answer is named `add_duration_to_datetime`.